**Grid, Pivot Table and ComboBox skills compared**

Three skills in DevExpress Blazor Components, a plugin in the Claude marketplace, build and configure components that present data to a user. They differ in the shape the data takes on screen.

| Skill | Component | What the component is | When the skill applies |
|---|---|---|---|
| `devexpress-blazor-grid` | DxGrid | A data grid, described in the listing as full-featured | Binding tabular data from IEnumerable, IQueryable or EF Core, among other sources |
| `devexpress-blazor-pivot-table` | DxPivotTable | An interactive pivot grid, also called a cross-tab analysis component | Pivot-style aggregation across rows and columns, such as sum, count and average |
| `devexpress-blazor-combobox` | DxComboBox | A drop-down or select editor | Sync or async data binding, searching and filtering |

The Grid skill concerns tabular data bound to the DevExpress Blazor Grid. With the Pivot Table skill the emphasis moves to aggregation, where values are summed, counted or averaged by row and by column. The ComboBox skill deals with an editor from which a user selects, and its binding can be either synchronous or asynchronous.

The descriptions also differ in how they state the target apps. DxGrid and DxComboBox are both described as being for Blazor Server, WebAssembly and Hybrid apps, while DxPivotTable is described simply as a component for Blazor.

Alongside these skills, the plugin includes an item called Dxdocs, which connects to api.devexpress.com.